**Watching a delegation as it happens**

You do not have to wait for a final answer to see how an orchestrator agent is handing work to its workers in Claude Managed Agents (beta). Workers operate in separate session threads, and the delegation to them can be tracked in real time on the session event stream. The three events to look for are `thread_created`, `thread_message_sent` and `thread_message_received`.